When an organization keeps its meetings in Outlook or Teams calendars, the Claude connector to look at is Microsoft 365. The choice follows from where the calendar lives: Outlook and Teams calendars point to the Microsoft 365 connector, while a calendar held in a Google account points to the Google Calendar connector, which you set up by signing in to Google.